The self-hosted Agent Proxy adds a host's credential to requests from Claude Code sessions, and that includes requests made by Claude's WebFetch tool. This matters when a host is listed only in `deniedDomains` in Claude Code's sandbox settings: WebFetch can still reach the host if the proxy allows it, and the proxy attaches that host's credential to the fetch.